`sync_status` can hold six strings on a plugin marketplace returned by the Claude Enterprise Plugins API, and each describes the most recent synchronization. `success` and `in_progress` are the two values that are not failures. The remaining four are `failed_content`, `failed_transient`, `failed_auth` and `failed_limits`. The field is `null` until a synchronization has first been attempted, and for a marketplace whose `source` is `manual` that first attempt never happens.